**Five managed keys listed in Claude Desktop v5.11492.0, and where each one was read**

Each managed configuration key in Claude Desktop has an MDM name for plist or registry deployment and a JSON path for local-file or bootstrap remote configuration. Release v5.11492.0 (2026-11-12) listed five new keys.

| MDM key | Type | JSON path |
| - | - | - |
| `remoteFileDownloads` (beta) | enum: `all`, `limited`, `none` | `codeSurface.remoteFileDownloads` |
| `autoModeClassifierModel` | string | `workspace.autoModeClassifierModel` |
| `builtinBrowserClientCertificateHosts` | string array | `builtinBrowser.clientCertificateHosts` |
| `enforceConsoleSignInOrgList` | boolean | `authentication.enforceConsoleSignInOrgList` |
| `deploymentLogo` | string | `appearance.deploymentLogo` |

The first governed SSH and WSL file downloads, and versions 5.1231.0 and later already read it. The fourth enforced Required organization for Claude Console sign-in.

Two keys accepted only one delivery channel. The app read `builtinBrowserClientCertificateHosts` at launch, from machine-wide device management alone, and ignored a value in a local configuration file, in per-user Windows policy, or served by a bootstrap server or the Admin Console. It read `enforceConsoleSignInOrgList` from a device profile alone, ignoring local-file, bootstrap-server and Admin Console values.

The contents of a device profile also decided the fate of the settings made in Setup. Including `autoModeClassifierModel` or `enforceConsoleSignInOrgList` replaced them. A profile holding only the other three keys left them in place.

Administrators had to update every device before adding these keys to a profile. Older Linux versions could refuse a profile containing any unknown key, older Windows versions refused one made up only of unknown keys, and the Setup settings then stopped applying too. The certificate host list was the exception: it was to be added first on macOS, and in a Windows policy that set other keys, so that sites kept working through the update.